On Claude Enterprise, a member whose spend limit increase request is approved automatically gets a temporary raise on their per-user limit. The raise carries an `expires_at` time, and at some point after it Anthropic reverts the limit. No other kind of spend limit can hold such a raise. The Claude API's beta spend limit object reports the raise in `auto_raise`, a field that callers can read but not write and that is `null` on limits without a raise.